**Requesting a data export or ownership transfer in Claude**

*I've been an Owner on our Claude account for a while and thought Owners could do everything. Can I request an export of our data, or ask to have Primary Ownership moved?*

Owners can do a lot, but not these two things. On Claude Team and Enterprise plans, only the Primary Owner can request data exports, and only the Primary Owner can request a Primary Ownership transfer. Owners, Admins and Users are all excluded from both. You'll need to ask whoever holds your organization's single Primary Owner role to submit the request. If you don't know who that is, check Settings > Account in Claude.